The cloud sandbox feature of Claude Managed Agents gives each session a fresh, isolated Linux container configured by a `type: cloud` environment. Its status is beta on every model, so `claude-opus-5-6`, `claude-sonnet-5-6` and `claude-haiku-5-5` all use it under the same beta label. Using the feature requires a beta header, and its value is `managed-agents-2026-04-01`.